**Q: A colleague swears that renaming an old chat or flipping a connector off and on keeps it from being auto-deleted in Claude Desktop. True?**

That worked only on older versions. With `chatSessionRetentionDays` or `taskSessionRetentionDays` set, Claude Desktop on third-party (3P) 6.28899.2 and later don't count these actions as activity: turning a connector or tool on or off, and renaming or pinning a chat or task without sending a message.

Earlier versions keep an idle chat or task for one more retention period after such actions, with different reach. From Claude Desktop 3.1623.0 until 6.28899.2, turning a connector or tool on or off can keep all of that user's idle chats and tasks. Renaming or pinning affects only the one chat or task.